Three HTTP 403 error codes from the beta Claude Tag Create Bundle endpoint, `POST /v1/organizations/claude_tag/bundles`, point to settings of the organization:

- `claude_tag_writes_not_enabled`: changes through the Claude Tag API are not enabled for the organization.
- `compliance_configuration_restricted`: the organization's compliance configuration does not let Claude Tag store anything new.
- `remote_sessions_not_enabled`: remote sessions are not enabled for the organization.